A meal-kit company's ordering agent works on its primary Claude model, then returns a 400 error whenever traffic shifts to the backup model. The failing requests all involve a supplier stock check, which the app marks as still in progress and completes later.

That pattern is async tools: replying to a slow tool call immediately and delivering its result afterward. The Models API reports support per model as `async_tools.supported` in `capabilities`. When the value is `false`, a request gets a 400 error if it contains either of these:

- the `wait_20261101` tool
- a `tool_result` block with `status: "running"`

Either one is enough to cause the error. The developer should read the flag for the backup model, then pick a backup that reports `true` or leave both items out of its requests. Even a `true` model can reject an async request for other reasons.